The `matter-update` skill of the litigation-legal plugin in anthropics/claude-for-legal gives two examples of how an event type narrows the log fields worth asking about. According to the skill, procedural updates usually touch only `stage` and `next_deadline`. A settlement offer, by contrast, might touch `materiality`, `exposure_range` and `status` in the matter's log row.